Brewers at a small craft brewery want to ask, "What temperature is tank four, and can you log today's gravity reading?" The answers live in the brewery's own database and sensor service, and the developer finds no ready-made Claude tool for fermentation tanks.

A user-defined tool is the fit. It is the most common case on the Claude API: the vast majority of tool-use traffic is user-defined tools calling into application-specific logic, whether a database query, an HTTP call or a file write.

The developer owns three things: writing the schema, running the code and returning the results. Here that means one schema for reading a tank and another for logging a measurement. When Claude sends a `tool_use` block, the brewery's code makes the HTTP call or the database write and returns the output in a `tool_result` block on the next request.